An in-app banner is scheduled for Monday in a product that turns sales calls into slide decks. It tells qualifying business clients that their prompts to Claude are no longer kept. The developer set the date when the AWS setup looked finished, but client requests still run through the old account.

The banner describes zero data retention (ZDR), which on Amazon Bedrock applies to a whole AWS account. Two events have to happen before a company tells its end customers that ZDR applies. First, its Anthropic account team confirms that ZDR is on, which the company has to ask for. Second, eligible end customers' traffic moves to the ZDR account, each request carrying that customer's user profile ID in the body.

The developer should drop the fixed date, hold the banner until both events are done, and show it only to eligible clients.